**Comparison: earlier Claude models and Claude Fable 5 at Base44**

Claude models have driven the app generation engine of Base44, a vibe-coding platform, since it launched in early 2025, according to Anthropic's July 2026 customer story about the company. Base44's team had therefore worked with earlier Claude models before it tested Claude Fable 5. The table sets out the contrasts that Base44 and its Head of Product, Yoav Orlev, reported.

| Situation | Earlier Claude models | Claude Fable 5 |
|---|---|---|
| Stuck on a problem | Kept working the spot in front of them | Looked elsewhere in the codebase for an existing solution |
| Turns to finish a task | More | Far fewer |
| Result of the first prompt | Skipped edge cases | More complete apps, with those edge cases included |

Orlev suggested that the first row explains why earlier models couldn't be trusted with core platform work. A fix probably already existed somewhere else in the code, yet those models did not recognize this and search for it. In his words: "The decision on what to do next is a crucial one and most of the time [earlier] models would take, I would say, a naive approach."

Claude Fable 5 showed the other behavior during a change to the harness behind Base44's in-app agent. Having gotten stuck, it reasoned that another part of the codebase had probably solved the same problem, investigated that part, and returned with the fix. Orlev said this reasoning was "something we haven't seen so often in other models."

The second and third rows come from Base44's testing of Claude Fable 5, where turn count and first-prompt completeness were the two results that stood out.